**Security engineer here. Can I count Claude Enterprise's verified-domain connector restriction as our DLP control for Claude?**

No. "Restrict verified-domain connectors to your enterprise" doesn't replace data loss prevention (DLP). It guards against someone accidentally connecting a work account to the wrong Claude account, for example linking work Slack while signed in to a personal Claude account. It isn't a control against deliberate data movement.

Its other limits matter for your assessment too. It covers only the supported connectors, it allows a connection when the service doesn't share the account identity needed for the check, it leaves existing connections in place, and it sends no notification to admins when a connection is blocked.